A technical writer is preparing notes for teammates on the legal terms in Anthropic's claude-code-playground GitHub repository. One teammate asks how to label a piece of work that someone else created, so that nobody mistakes it for the sender's own.

The Individual Contributor License Agreement v2.2 supplies the exact wording in section 7, Third-Party Work. Work that is not the contributor's original creation goes to Anthropic, PBC separately from any Contribution (the agreement's term for a contributor's own original submitted work), and it is conspicuously marked:

```
Submitted on behalf of a third-party: [named here]
```

The third party's name goes where the bracketed placeholder stands. The label is one part of the procedure. Section 7 also has the submitter identify the complete details of the work's source and of any license or other restriction they personally know about.